# Worked example: a missing statement gets proved in `/math-proof:siege`

This example follows the judge of the siege skill, part of the math-proof plugin for Claude Code, through rounds after ESC_ROUND.

**The summary.** No complete proof or refutation of the goal is in hand, so the judge's summary carries a section headed exactly 'The chain and the missing statement'. It is rewritten each round and has four parts: Chain, Missing statement, Why it should hold, and Tried so far. In the Chain part the judge derives the goal step by step from PROVED ledger results, cited by number, plus exactly one unproved statement. A judge pursuing a disproof would derive the negation instead. Had the material not yet reduced to a single statement, the judge would have chosen the strongest intermediate claim needed next and said what would still remain after it.

**The result.** Suppose a worker's answer file in the next round proves that missing statement exactly as stated, and the chain needs nothing further. The skill treats this as a complete proof of the goal. The judge records the [GOAL] line as PROVED (REFUTED for a disproof), citing the entries the chain uses and naming the new proof's locator.

**The audit.** The verify queries must carry the whole chain: the cited entries' arguments and the new proof, each spliced from its answer file and joined by the derivation from last round's summary.

**The certifications.** Each positive verdict becomes an [AUDIT] line from a separate verify query that checked the full written chain, not an outline. The line names its query's locator, in the form `round3_q2`, and cites the [GOAL] line or a line it cites as "entry 12" or "#12". One [AUDIT] line at least must point at the [GOAL] line directly.